**My self-hosted Claude Managed Agents server reports `not_ready`, and something called `upstream` is marked `failed`. What does that mean?**

It means that the Claude API rejected your Claude API key. A `not_ready` answer from the readiness check includes individual checks, and the one whose state is `failed` points to the problem. For `upstream` on the Docker Compose stack, correct the value of `ANTHROPIC_API_KEY` in `.env`, then run this in the terminal that you use for Compose:

```bash
docker compose up -d
```

The key in question is your Claude API key. It's different from the server API key, stored in `.env` as `CMA_SERVER__API_KEY`, which the `ant` CLI uses to call your server. If your shell also sets `ANTHROPIC_API_KEY`, run `unset ANTHROPIC_API_KEY` first, because Compose uses the shell's value.